A fitness-coaching app calls the Claude Messages API from many files. Its developer has been searching the codebase by hand for old model names and keeping a list of requests that might fail on Claude Opus 5.6.

Claude can help with this through the `/claude-api` command. To see what would break while leaving the code untouched, the developer enters:

```text
/claude-api list what breaks moving to claude-opus-5-6. Don't edit code.
```

To have Claude migrate the existing project:

```text
/claude-api migrate this project to claude-opus-5-6
```

The check is useful because replacing model names is only part of the job. Requests that work on the app's current model can return a 400 error on Claude Opus 5.6 when nothing but the model ID changes.